Tracking to-dos from Claude is one use of a notes plugin on the Claude Marketplace, and four tools in its list are named for tasks. They are `tasks_get`, `tasks_add`, `tasks_update` and `tasks_delete`, one each for getting, adding, updating and deleting. The plugin that provides them is Craft, whose tagline is "Notes & second brain".